Protecting API credentials from exposure is the purpose of one default in Anthropic's library for calling the Claude API from TypeScript and JavaScript. A developer who puts the library into code that executes in a web browser will find that this use is switched off unless it is deliberately enabled. The default belongs to the Anthropic TypeScript SDK (`@anthropic-ai/sdk`), which keeps browser support off because running there could reveal the credentials.